Descript, an AI-powered video editing platform, uses Claude Tag as its first line of support for data requests and initial analyses, according to Anthropic's November 2026 Claude Tag guide for startups. Product, growth, RevOps and finance ask their questions in Slack and receive answers grounded in Descript's dbt models. The data team tracks the artifacts Claude generates to learn which data assets matter most across teams. Its own time goes to strategic questions and to building the context that makes self-serve work.